# The Legacy Cost Report for Claude Enterprise

Get Cost Over Time is a Claude API endpoint that shows how an organization's cost in USD moves across a date range. Its address is `GET /v1/organizations/analytics/cost_report`. Organizations on a Claude Enterprise plan can call it, and the API key must carry the `read:analytics` scope.

## Status

The endpoint is marked legacy and belongs to the older family of Claude Enterprise usage and cost reports. A new integration should call `GET /v1/organizations/analytics/cost`, part of the Usage and Cost Analytics API.

## Buckets

The report divides the date range into time buckets, which are equal intervals of a day, an hour or a minute. `bucket_width` chooses the interval, and `limit` caps how many buckets arrive on one page. The smallest allowed `limit` is 1.

| `bucket_width` | Default `limit` | Maximum `limit` |
|---|---|---|
| `1d` (default) | 7 | 31 |
| `1h` | 24 | 168 |
| `1m` | 60 | 256 |

## Groups

Without `group_by[]`, a bucket holds a single total. Adding dimensions splits that total into one row per group. Eleven dimensions exist: `claude_tag_category`, `claude_tag_user_id`, `context_window`, `cost_type`, `inference_geo`, `model`, `product`, `rbac_group_id`, `slack_channel_id`, `speed` and `token_type`.

A bucket lists its top 100 groups at most. Groups past that cap get no row in the bucket, and no remainder row collects them. When a dimension has more than 100 distinct values, the grouped rows are therefore not exhaustive.

```
GET /v1/organizations/analytics/cost_report?starting_at=2026-03-01T00:00:00Z&group_by[]=model
```

Because this request leaves `bucket_width` and `limit` unset, it returns daily buckets, up to seven on the page, each broken out by model.